`Schema is too complex for compilation.` is the message of a 400 error from the Claude API for structured outputs. It appears when a request goes past the internal limits on compiled schema size, and it means that the request's schemas, taken together, are more complex than can be compiled efficiently. Reducing schema complexity resolves it.